# Code review: a Claude Code settings file

A teammate proposes this `~/.claude/settings.json`. The stated goals are to allow auto-updates again, silence the mounted drive prompt, keep native copy-on-select, and skip the official plugin marketplace.

```json
{
  "env": {
    "CLAUDE_CODE_DISABLE_NONESSENTIAL_TRAFFIC": "0",
    "CLAUDE_CODE_DISABLE_MOUNTED_DRIVE_RM_PROMPT": "1",
    "CLAUDE_CODE_DISABLE_MOUSE": "1"
  }
}
```

**First entry: remove it.** `"0"` doesn't re-enable anything here. `CLAUDE_CODE_DISABLE_NONESSENTIAL_TRAFFIC` differs from most on/off variables in that `0` and `false` both still disable the traffic. Only unsetting it allows the traffic again.

**Second entry: move it.** Claude Code ignores `CLAUDE_CODE_DISABLE_MOUNTED_DRIVE_RM_PROMPT` in a settings `env` block. The variable turns off the mounted drive prompt for paths such as `/Volumes/USB`, requires v2.1.304 or later, and belongs in the environment that launches Claude Code.

**Third entry: approved.** It disables mouse tracking in fullscreen rendering, which preserves the terminal's own copy-on-select, and `PgUp` and `PgDn` continue to scroll.

**Missing entry: the marketplace.** The nonessential-traffic variable covers neither the marketplace auto-install nor gateway model discovery, which has its own opt-in. Add `CLAUDE_CODE_DISABLE_OFFICIAL_MARKETPLACE_AUTOINSTALL`, which disables automatic registration. Be aware that once an interactive session has skipped registration because of it, unsetting it doesn't bring a retry. Running `claude plugin marketplace add anthropics/claude-plugins-official` registers the marketplace whenever it is wanted.

The revised file and launch commands:

```json
{
  "env": {
    "CLAUDE_CODE_DISABLE_MOUSE": "1",
    "CLAUDE_CODE_DISABLE_OFFICIAL_MARKETPLACE_AUTOINSTALL": "1"
  }
}
```

```bash
export CLAUDE_CODE_DISABLE_MOUNTED_DRIVE_RM_PROMPT=1
claude
```